# How Auto mode reviews actions in Claude Desktop on 3P with Microsoft Foundry

In Auto mode, a safety check examines Claude's actions and blocks the ones that it judges risky. In Claude Desktop on 3P, which is Claude Desktop running against a third-party inference provider such as Microsoft Foundry, sessions ask the model provider to perform this review. Every request that asks for a review also describes the session to the provider, including details such as folder paths and a user name.

A second reviewer exists for now. Claude Code, the engine that runs Claude Desktop's sessions, has a built-in safety check that reviews actions when the provider doesn't. Announcements call the built-in check "client-side checks" and the provider's review "server-side checks".

The built-in check has an end date: February 16, 2027, at 10 AM Pacific Time (18:00 UTC). The date applies to all organizations.

What happens afterward depends on whether the provider answers. A session that receives the provider's review works as it did before. An action that needs a review and gets none either waits for a user's approval or doesn't run.

The end of the built-in check also changes the effect of one variable. From that point, sessions request the provider's review even when `CLAUDE_CODE_AUTO_MODE_SERVER` is `0`. An administrator who depends on that variable to keep Code sessions from sending session details to the provider should turn off **Allow Auto mode** (the `autoModeEnabled` key) before the check ends.